**I have a day of `response.usage` logs from our Claude API app, so I can state projected savings in dollars as measured fact, can't I?**

Lead with a percentage instead. When your evidence is app-side `usage` logs, or only a bill total someone reported, quote each lever's savings ceiling as a percentage of the current bill. Dollars may appear only as a parenthetical in the form "(~ $Y at your reported $X/mo)". With made-up numbers, that reads "up to 20% of the current bill (~ $400 at your reported $2,000/mo)". The percentage is the claim, and the dollar amount is just arithmetic on the reported total. Dollar ranges labeled `measured` are reserved for profiles built on usage and cost reports.